Wei, a backend developer, feeds Claude one instruction at a time when he compares logging libraries: look this up, now read my notes, now calculate these totals, now summarize. He stays at the keyboard just to send the next step.

With the unified Claude experience, where chat and Claude Cowork share one conversation, he can hand over the whole job. Given a multi-step task, Claude works through the steps on its own, such as searching the web, reading his files, running code, and putting the results together. Wei doesn't need to break the work into steps. He writes one request naming the outcome, the format, and the files, links, or apps to work from.

The unified experience is available on Pro, Max, and Ultra plans on web, desktop, and mobile, and on Team and Enterprise plans where **Chat and Cowork unified** is turned on.